Reading members, invites, or custom roles takes a `read:members` key per organization when you move an older audit key to Centralized Management, where keys span the organizations under a parent that includes a Claude Enterprise organization. The cross-organization key itself, created on admin.claude.com, gets `read:rbac_groups`, `read:compliance_org_data`, `read:compliance_user_data`, and `read:compliance_activities`. Those four are what you select instead of the old key's `read:org_audit` scope.